HIPAA Business Associate Agreement (BAA) coverage is not currently available for Claude Managed Agents (beta), and Zero Data Retention (ZDR) eligibility is not available either. ZDR has a single exception: self-hosted Managed Agents under Legacy ZDR. That exception is stated for ZDR only. Sessions in Managed Agents are stateful resources, and their transcripts persist until you delete them.